**Why a Claude cost report can look 100 times too high**

A spend of $412.80 USD is reported as `"41280.000000"`, so a dashboard that treats the value as dollars overstates it a hundredfold. The value counts cents and is delivered as a string carrying six decimal places. That format holds for both `amount` (cost after discounts) and `list_amount` (cost at list prices) on the Usage and Cost Analytics API's beta endpoint `GET /v1/organizations/analytics/cost`.